Anthropic Interviewer transcripts can be removed through a deletion request. For sessions of this research survey tool completed on or after September 29, 2026, Anthropic responds by deleting the transcript from its internal stores and, if the participant consented to public release, from its public repository as well. After such consent, Anthropic is unable to guarantee that every copy is gone. Other people may, for example, have accessed the transcript in the public repository and copied it between its release and its removal.